**Who actually runs the function**

Jonas is adding live share prices to an investing newsletter's chatbot. He described his price function to Claude and is puzzled that nothing on his server ran.

The Claude API's `tools` parameter defines two types of tools: client tools and server tools. His function is a client tool, so running it is his job. The model may return a `tool_use` content block:

```json
{
  "type": "tool_use",
  "id": "toolu_01D7FLrfh4GYq7yT1ULFeyMV",
  "name": "get_stock_price",
  "input": { "ticker": "^GSPC" }
}
```

Jonas runs the tool with that input and optionally returns the result in a `tool_result` block within a subsequent `user` message:

```json
{
  "type": "tool_result",
  "tool_use_id": "toolu_01D7FLrfh4GYq7yT1ULFeyMV",
  "content": "259.75 USD"
}
```

Server tools, such as the web search tool, differ: each has its own behavior, so this loop describes client tools only.